**Versions of an `anthropic_skill`: where they come from**

An `anthropic_skill` resource in the Anthropic Terraform provider gains a version with every apply that changes one of its files, and its `latest_version_id` attribute shows the newest. A version can also be published outside Terraform. The next plan then displays a "Skill changed outside Terraform" warning, but it can't show what changed in the skill's files. Terraform proposes publishing the files you declared as another new version, and the next apply carries that out.